Omni Analytics supports linked billing, a feature in beta. Under this arrangement, a customer links its Claude Platform organization in Omni Analytics, and Anthropic then bills the customer for the Claude usage there. One condition applies: the link is available if Anthropic bills that Claude Platform organization directly. Omni Analytics is an AI analytics platform listed in the Claude Marketplace.